Settings > Cowork > Preferred browser is where a Claude Cowork user picks between two browsers: the Claude in Chrome extension and the browser built into the Claude Desktop app. The built-in browser needs nothing installed and is rolling out gradually. The default depends on prior use. For people who already use Claude in Chrome, it stays the preferred browser for Cowork; for everyone else, Cowork uses the built-in browser by default.